**Q: My understanding is that forced tool calls are a family thing: Opus models allow them and Fable models don't. So bumping Claude Opus 5 to Opus 5.5 is safe, right?**

It is not safe. Support for forced tool use is decided per model version, and the split runs through both families. Claude Opus 5 and Claude Fable 5 accept `tool_choice` values `any` and `tool`. Claude Opus 5.5 and Claude Fable 5.1 reject both with a 400. This setting works before your bump and fails after it:

```json
{"type": "tool", "name": "get_weather"}
```

Before changing the model, switch `tool_choice` to `{"type": "auto"}` and state in the prompt which tool to use. Since `auto` doesn't guarantee a call, add a check for one and retry when it's missing.